Customers of a data-cleanup product describe messy text, and Claude returns a regular expression that can be run against their sample rows. The developer wonders whether a cheaper model could write the pattern while a stronger one checks it.

This task shape is among the few where a team of models deserves a look. In multi-model setups, verification transfers from one model to another, while capability does not. A visible, checkable artifact such as the regular expression gives a second model something concrete to verify; the stronger model's skill does not pass to the writer.

In an eval-driven cost-reduction search, this exception earns a task-shape preflight at Step 6, the last step. The pair still has to beat what one model delivers by adjusting effort, a bar that no team shape cleared on representative benchmark evals. The product's own eval decides.